**What a very small budget can still tell you**

Imagine a user who wants many Claude API speed changes weighed on an eval but can't fund a fresh confirming pass at the end. Before work begins, they hear that the outcome will be limited. What they receive is a set of directions, each with an approximate size, sorted into solid ones and hints, along with a price for settling every one. The missing step is the final re-run of the measured latency search.